`thread_unsupported_request` ends threading for a conversation in code that sends the `thread` field by hand. It appears at `error.details.error_code` and can come back from both request types of a message thread (beta, Messages API): the create request that stores a conversation and the continue request that extends it. The failed turn is resent as an ordinary request with the full conversation and no `thread` field, and all later turns go the same way. In Python:

```python
threaded = False
reply = client.beta.messages.create(
    model="claude-opus-5-6", max_tokens=16000, cache_control={"type": "ephemeral"},
    system=SYSTEM,
    messages=history + new_messages,
)
```